A join key should keep pointing at the same account after a rename or a new email address, and it should look the same wherever it appears. In Compliance API activities, the field with those properties is `actor.user_id`, a stable, opaque identifier that is consistent across all endpoints and activity payloads. Make it the primary key in your SIEM (security information and event management) joins, and fall back to `actor.email_address` against the directory if no stable ID is available. Expect the two fields when `actor.type` is `user_actor`.